**Archive: the permanent read-only state of an agent**

Archive is a lifecycle operation on an agent, the reusable and versioned configuration that sessions reference in Claude Managed Agents (beta, header `managed-agents-2026-04-01`). It makes the agent read-only and cannot be undone. Existing sessions continue to run, but new sessions cannot reference the archived agent. The API also rejects updates to archived agents.